`/ip-legal:takedown`, the DMCA skill in the ip-legal plugin of Anthropic's claude-for-legal repository, begins by having Claude load the user's practice profile from this path:

```
~/.claude/plugins/config/claude-for-legal/ip-legal/CLAUDE.md
```

If the file does not exist, or if it contains `[PLACEHOLDER]` markers, Claude is to stop and tell the user to run `/ip-legal:cold-start-interview`, the interview that writes the profile. The stated reason is that the takedown skill depends on the user's approval matrix and practice profile.